**Is `marketplace_id` required when I create a plugin over the API? And where's the ID of the build I just sent?**

You can leave it out: with no `marketplace_id`, the Claude Enterprise Plugins API uses the library marketplace. To upload somewhere else, look up the organization's manual marketplaces first and pass the ID you want as `marketplace_id` in the create request:

```
GET /v1/organizations/plugin_marketplaces?owner_type=organization&source=manual
POST /v1/organizations/plugins
```

The build's version ID comes back as `latest_version_id` in the create response. Save it, because that first build becomes the served version, the one members get. Being served doesn't make the plugin available by itself. A new plugin inherits its marketplace's default installation setting, which is `not_available` unless someone has set one.